**How an agent upgrade can hide advice from your code**

An application that logs what a consulted model recommended can lose that text after a model change. The sequence runs like this: the agent's new model needs a valid partner, the only compatible partners might be models whose advice reaches the agent in full but reaches the client as a placeholder, and the logging code then has no advice to read. The partner is the advisor in Claude Managed Agents (beta). Review how consultations work before changing either of the two models.